**Q: If we want to try AI on our alerts, I assume we start small instead of pointing it at the entire queue?**

Correct. Anthropic's post "Preparing your security program for AI-accelerated offense" says it's not worth trying to automate the whole queue at once. Its practical tip is to pick one noisy rule with a known-high false positive rate and wire a frontier model into that rule's alert stream, with read-only access to the underlying data. The model produces a structured disposition for every firing. You then measure its agreement against a human reviewer for two weeks. If the agreement rate is tolerable, you expand to the next rule.